**Requesting one day of plugin usage**

Plugin analytics in the Claude API start at 2026-01-01 and typically become available one day later than the activity, with the exact lag depending on the query. If a request names a day whose data is not ready, the error message states the most recent day that can be fetched. Numbers already returned can still shift by a few percent in the days afterward. On the beta endpoint `GET /v1/organizations/analytics/plugins`, a single UTC day in YYYY-MM-DD form is requested with the `date` query parameter:

```
?date=2026-02-03
```